# How to add a well-scoped action to the email-agent demo

Actions in the email-agent demo, a TypeScript project in anthropics/claude-agent-sdk-demos, are one-click operations in the chat interface. You write a *template* (a `config` with a `parameterSchema`, plus a `handler` function), and the agent turns it into *instances*, which are buttons with parameters filled in. These steps follow the practices in the demo's Actions Specification (v2).

1. **Start from a real workflow.** Tailor the template to this user's vendors, customers and processes. A person who chases ACME Corp for payment gets `send-payment-reminder-to-acme`, not a catch-all `send-email`.

2. **Name it verb, noun, context.** `forward-bugs-to-engineering` says what happens, to what, and for whom. `archive-old-newsletters` and `summarize-ceo-weekly-updates` are specific in the same way. Template files go in `agent/custom_scripts/actions/`.

3. **Document the parameter schema.** Describe each parameter clearly and include examples, such as `"INV-2024-001"` for `invoiceNumber` or `15` for `daysPastDue`.

4. **Test the handler.** Cover edge cases and run it against real user data.

5. **Have the agent create specific instances.** The label and description carry the full context. "Archive newsletters from TechCrunch, Morning Brew, and Hacker News older than 30 days" tells the user what a click will do, whereas "Archive emails" is too generic.

6. **Plan for cleanup.** Prune old instances periodically.

Steps 1 and 5 ask for specificity at two levels: the template fits one user's process, and each instance describes one concrete case of it.